**I took `fast-mode-2026-02-01` to be a model version or an expiry date. What is it really?**

It's the name of a beta header. On Claude Platform, a beta header lets a request use experimental features and new model capabilities before they become part of the standard API. This one belongs to fast mode, the setting that delivers up to 2.5x higher output tokens per second at premium pricing.

The header goes alongside `speed: "fast"`, which is still how a Messages API request on the Claude API opts in. It is listed as required only for Messages API requests to Claude Opus 5, where fast mode is a research preview and access comes through your account manager. Claude Fable 5.2, Claude Mythos 5.2, Claude Opus 5.6 and Claude Opus 5.5 have no required header listed.